**Three installs share our Claude Enterprise MCP tunnel, and the third can't move to the new certificate authority until next week. Will it keep working for a few days if we revoke the old CA on Friday?**

It won't. Revoking a certificate authority (CA) takes effect at once: requests fail immediately on any install that still uses that CA. Your third install would be down from the moment of revocation, and only two things bring it back. Either an Owner adds the revoked CA to the tunnel again, or you replace the CA on that install.

Leave the old CA active until all three installs serve a certificate from the new one and a tool call through the tunnel succeeds. Ask an Owner to revoke it after that.